Rafael is modernizing an old MDM profile for Claude Desktop on a third-party (3P) deployment at a shipping broker. The profile hides Claude.ai sign-in with `disableDeploymentModeChooser`, but another team runs the bootstrap server, and he wants a sign-in rule that their server cannot change.

`deploymentMode`, available since version 4.16336.0, is the replacement for the older key. Where the profile had `disableDeploymentModeChooser` set to `true`, he uses `3p`:

```json
{ "deploymentMode": "3p" }
```

This gives Rafael what he is after. A bootstrap server can change `disableDeploymentModeChooser`, but it cannot change `deploymentMode`, which is set only in an MDM profile or the local configuration file. If both keys are present, a `deploymentMode` of `3p` or `1p` wins. Devices running earlier versions of Claude Desktop do not read the new key at all.